For months, an operations manager at a translation agency kept a spreadsheet of API calls, copied from application logs, to estimate how much the team used Claude and what it cost.

Anthropic's Developer Console gained a place for this information. According to the evaluation answers in the Claude Cookbook guide "Retrieval augmented generation" (July 2, 2024), three tabs were released in the Developer Console on June 27, 2024: Usage, Cost and Rate Limits. Together they showed API usage, billing details and rate limits. For the manager, that covered the two questions behind the spreadsheet, how much was used and what was billed, and it added the limits that applied to the agency's requests. This describes the console as of that June 2024 release.